Changing only the effort level is possible at points where a system instruction would be refused, such as the start of `messages` or after a plain `assistant` reply. The entry must be added after all previously sent messages, and it renders nothing where it lands. Pair it with a neighboring `system` message that contains text, however, and the Claude Messages API evaluates both as a group under the placement rules for content. This empty-content entry, available on models that support mid-conversation system messages, is the effort-only message.